**Q: Can a Claude agent avoid double-booking someone, or do I have to compute the free slots myself before I call the API?**

Give the agent a way to read the calendar and it can check before booking. Anthropic's tool-using agent tutorial puts two tools in the `tools` array: `list_calendar_events`, which returns the events on a date, and `create_calendar_event`, which makes a new one. The user asks `claude-opus-5-6` to see what's on Monday, March 30, 2026 and then schedule a one-hour planning session that avoids conflicts.

The listing tool returns an existing meeting from 14:00 to 15:00. In the tutorial's expected output, Claude reports finding the 2pm to 3pm meeting and places the planning session at 10am to 11am so that the two don't overlap.